`fetch-claude-metrics.sh` is the example Bash script in the Claude Code ROI guide that automates report generation with live data. It calls the Prometheus query API at `http://localhost:9090/api/v1/query?query=...` using `curl -s`, and pipes each response to `jq -r '.data.result[0].value[1] // "0"'`, which falls back to 0. The extracted values are then inserted into a `claude -p` prompt. One of its fetch lines:

```bash
TOTAL_COST=$(curl -s "http://localhost:9090/api/v1/query?query=sum(claude_code_cost_usage_USD_total)" | jq -r '.data.result[0].value[1] // "0"')
```